`getUsageDashboard()` is a JavaScript example in the Minutes Calculation for Billing guide of the partner-built Zoom plugin, a Claude plugin for planning, building and debugging Zoom integrations. The guide is the file `partner-built/zoom-plugin/skills/general/use-cases/minutes-calculation.md` in the GitHub repository anthropics/knowledge-work-plugins. The function summarizes Zoom Video SDK usage in participant-minutes, meaning the sum of each participant's session duration. Its returned object has four parts: `currentMonth`, `projection`, `previousMonth` and `topSessions`.

```javascript
const { currentMonth, projection, previousMonth, topSessions } = await getUsageDashboard();
```